A warehouse systems administrator has scripts that run well until a supplier sends something unexpected, at which point they stop and wait for him. He wants to understand what would make an AI-based approach behave any differently.

Anthropic's guide "Building Effective AI Agents" explains the gap. Traditional automation, it says, requires rigid prewritten scripts with every step mapped in advance. AI agents, which are language model systems that direct their own processes and tool use, work another way. The guide lists what they do: assess a task, choose appropriate tools, try approaches, evaluate results, and adjust strategies as needed. It compares this to the way a skilled employee tackles unfamiliar projects. In the administrator's terms, his script can only follow the steps he mapped, while an agent as the guide describes it evaluates each result and can change its strategy.